**I like strict schema validation. Should my Inference hooks server reject a request containing fields or block types it doesn't know?**

No. The Inference hooks protocol for Claude Enterprise grows over time, and your AI security server must never reject a request over an unfamiliar block type or field. In each frame (the request body Anthropic sends), read what you recognize and ignore:

- unknown fields at any level
- unknown keys in `metadata`
- new `source.application` values
- content blocks or labels whose `type` is unrecognized
- messages whose `role` is neither `user` nor `assistant`, which a later revision may introduce

Tool arguments are a different matter. What appears in a tool's `input` isn't a protocol field, so include those arguments in your scan even when their names are unfamiliar.